Omar joined a digital health company as its first infrastructure engineer and inherited an AWS account full of resources nobody documented. A colleague left him an exported file listing everything in the account, and he wants to compare each entry against AWS's own eligibility list without going line by line.

The hcls-stack-check skill, part of the AWS Startups Solution Architecture plugin in the Claude marketplace, reads an AWS account's resource inventory. It accepts either a live pull from AWS Resource Explorer or a local export. For each resource it reports two facts, and one of them is whether that resource's service appears on AWS's published list of HIPAA Eligible Services. Because a local export is a valid input, Omar can use the file he already has, or run a live Resource Explorer pull for a current view.